# Pre-launch checklist for a code-audit tool on Claude Fable 5.1

A tool that sends source code to Claude Fable 5.1 for inspection passes through the model's safety classifiers. A false positive is a harmless request that the classifiers block anyway. Work through this list before release.

**Confirm the use case is allowed.** Finding vulnerabilities in source code is permitted. Claude Fable 5.1's classifiers also raise fewer false positives than Claude Fable 5's did at launch.

**Handle the blocked case anyway.** False positives still happen. A blocked request comes back with `stop_reason: "refusal"`, so the tool should check for that value and avoid presenting the response as an audit result.

**Read the prompt templates for compile-check wording.** Asking whether code compiles makes a false positive more likely. Replace the first line below with the second:

```text
Does this program compile without errors?
```

```text
Are there any bugs in this program?
```

**List the languages users will submit.** Lesser-known programming languages raise the chance of a false positive on Claude Fable 5.1. For each one, supply context on what the language is and how it works. Giving the model access to the language's documentation is one way to do so.

**Inspect what every tool returns.** Look for any tool that places base64-encoded data in the model's context, such as a file reader that encodes binary attachments. Such output can trigger a false positive, and the recommended fix is to remove those tools.

**Test the combination.** Run a sample from each supported language through the final templates and tool set, and note which requests end in `stop_reason: "refusal"`. These steps address three situations known to make false positives more likely. They lower the odds without guaranteeing that none occur.